**Worked example: preparing a town council packet for Claude**

A clerk receives five files before a meeting and wants Claude to work with them through the Messages API. The content block, meaning the typed item in a message that carries the file, depends on what each file is.

**`minutes.pdf`.** A PDF (`application/pdf`) is uploaded through the Files API and referenced in a `document` block. The clerk wants citations, so the block gains three optional fields, all at the top level beside `source`:

```json
{
  "type": "document",
  "source": {"type": "file", "file_id": "file_011CNha8iCJcU1wXNR6q4V8w"},
  "title": "March minutes",
  "context": "Approved minutes of the previous meeting",
  "citations": {"enabled": true}
}
```

**`agenda.docx`, text only.** Word files are not supported by the `document` block. The clerk converts the agenda to plain text and places that text directly in the message.

**`park_proposal.docx`, with site drawings.** Because this Word file contains images, it is converted to PDF first. Claude's PDF support has built-in image parsing, and the PDF version also allows citations.

**`notes.md`.** Markdown is already plain text, which leaves two options: include the contents in the message, or upload the file with an explicit `text/plain` content type and use a `document` block.

**`traffic_counts.csv`.** The same two options would apply if the rows only had to be read as text. The council wants a chart, so the file is uploaded for the code execution tool and referenced with a `container_upload` block, the block for datasets and other files whose MIME type varies.

Had the packet included a photograph, it would have gone in an `image` block. An Excel (.xlsx) file to be read as text would follow the agenda's path, since the `document` block doesn't support it either.